The Nutrient PDF Editor plugin, according to its Claude marketplace listing, displays PDFs through a component called the Nutrient Web Viewer. That viewer renders inside the Claude conversation itself. The listing states the result this way: "you and Claude share the same view". The person in the chat and Claude are therefore looking at one common display of the PDF.